A solo trademark practitioner has several new disputes in one week: a web address that mimics a client's brand, a product name that was never registered, and an infringer based abroad. She wants the draft letters to catch the legal angle particular to each. The cease-desist skill in the ip-legal plugin (Anthropic's claude-for-legal repository) lists "jurisdiction-specific hooks" for Claude to watch for while drafting a cease-and-desist letter.

In US matters there are three: Anti-Cybersquatting (15 U.S.C. §1125(d)) for domain matters, §43(a) for unregistered marks, and §504(c) for pre-registration timing. Her first two disputes match the first two hooks. For a non-US matter like her third, the skill tells Claude to flag the forum and to note that the draft may need foreign associate review.